**Tracking every agent's state from one Managed Agents stream**

To follow when each agent in a Claude Managed Agents multiagent session starts and stops, read the session-level stream, `/v1/sessions/{session_id}/events/stream`, also called the primary thread. Managed Agents is a beta feature. A newly spawned thread shows up with its `session_thread_id` and `agent_name` in `session.thread_created`. The start of work is signaled by `session.thread_status_running`. When the agent pauses for input, the reason arrives as `stop_reason` on `session.thread_status_idle`. A thread's end is marked by `session.thread_status_terminated`.